Priya administers the repositories of a hospital-scheduling vendor. She has drafted approval rules and wants to watch for a week what they would demand of real pull requests before they bind anyone.

Claude Approvals has an observe mode for that. With `mode: observe` at the top level of the policy file, `.claude/approvals.yml`, the **Claude Approvals** check only shows what the rules would decide:

```yaml
version: 1
mode: observe
rules:
  - purpose: "A change takes two people."
    paths: ["**"]
    verdict: { claude: comments, seats: 2 }
```

When the results match her intent, Priya deletes the `mode: observe` line. The default mode is `enforce`, so the rules are enforced without it. Because Approvals reads policy files from the default branch, the deletion has to merge there before it counts.